**Q: I'm new to our IT team and was asked to set up a feed of Claude Academy enrollments into our internal tools. Where do I even begin?**

Begin with your organization's primary owner, since that person takes the first step. The primary owner creates an Admin API key and gives it the `read:academy` permission, which Anthropic introduced as a new permission alongside this feature. With that key, your software can call the read-only Admin API endpoint `GET /v1/organizations/academy/enrollments` to read current members' Claude Academy enrollments, their status and their completion dates, for courses that count toward your organization. This works for eligible Claude Enterprise organizations.